The example 200 response of Get Agent (Amazon Bedrock), the beta Claude API endpoint for retrieving a Managed Agents agent, is a JSON object with 18 top-level fields: `id`, `archived_at`, `created_at`, `created_by`, `description`, `mcp_servers`, `metadata`, `model`, `multiagent`, `name`, `resource_arn`, `skills`, `system`, `tools`, `type`, `updated_at`, `version` and `execution_identity`. The `type` field has the value `"agent"`. In that example, `archived_at`, `multiagent` and `resource_arn` are all `null`.